Marta runs IT for an architecture firm. On Monday morning three designers told her that Cowork had vanished from their workday, and she spent an hour asking fellow admins in chat whether anyone had flipped a switch.

The Claude Compliance API answers this directly. Its activity feed, `GET /v1/compliance/activities`, records `org_cowork_disabled` (object `OrgCoworkDisabled`) when Cowork is disabled for an organization and `org_cowork_enabled` (object `OrgCoworkEnabled`) when it is enabled. Marta can request both types:

```
GET /v1/compliance/activities?activity_types[]=org_cowork_enabled&activity_types[]=org_cowork_disabled
```

Both activities carry `previous_value` and `current_value`. Each of these fields is optional and holds a boolean or null, so her script should rely on the activity type and tolerate a missing or null value. A page can hold fewer than `limit` activities while `has_more` is `true`, so she keeps paging until `has_more` is `false`.